Letting Anthropic see your prompts to Claude Opus 5.6, along with the model's responses, is how a project meets that model's retention rule on Claude Models on Google Cloud (Google managed). The setting that grants this access is called data sharing. The rule exists because Claude Opus 5.6 belongs to the Covered Models, whose data must be retained for 30 days. One exception applies: customers who qualify can use Covered Models with zero data retention, and the account team is the place to ask about eligibility.